`policy-monitor` is an agent in the `ai-governance-legal` plugin of Anthropic's claude-for-legal repository. It watches for drift between a team's AI governance policy and the team's practice, and it proposes updates. It has two modes with different prerequisites. The sweep works only if an outputs folder has been configured, which is done during setup. Direct-query mode needs no outputs folder.